Word (By Anthropic), the Claude plugin marketplace extension that lets Claude control Microsoft Word on macOS through AppleScript automation, provides nine tools. They are `create_document`, `open_document`, `get_document_text`, `insert_text`, `replace_text`, `format_text`, `save_document`, `close_document` and `export_pdf`. Together these tools give Claude the means for document creation, editing, formatting and management in Word.